Recording a scored round in `/claude-api hillclimb`, the loop that improves a Claude-powered app against a fixed eval, updates two files. In `_state.json`, the round number is always updated, while `best` changes only if this round's test score beats it. In `narrative.md`, the status table at the top is brought up to date, and the summary paragraph beneath it is rewritten to cover every change so far.